Tomasz has three weeks to ship a tool that investigates failing tests for a mobile banking app's engineering team. His task list so far contains none of the investigation itself: write a loop that calls the model repeatedly, build somewhere safe to execute commands, wire up each tool, and keep the whole thing running.

Claude Managed Agents, currently in beta, removes those items. It supplies the harness and infrastructure for running Claude as an autonomous agent, so Tomasz does not build an agent loop, a sandbox, a tool execution layer or a runtime. He gets a fully managed environment in which Claude can read files, run commands, browse the web and run code securely.

His remaining work is configuration: define an agent (model, system prompt, tools, MCP servers, skills), create an environment for it to run in, start a session and send the task as an event.